A logistics company reaches Claude through Amazon Bedrock, and a sister team uses Google Vertex AI. A developer there is designing a freight-document assistant and would like to upload each carrier's rate sheet once, then point to it by an identifier in later requests.

On Claude Platform, that pattern is the Files API. In the Anthropic Python SDK (0.124.0 or later), `client.files.upload` stores the file, and Messages API content blocks reference it with `file_id`. Platform availability decides whether it fits here, though. The Files API is not available on Amazon Bedrock, and it is not available on Google Vertex AI.

A design that depends on `file_id` references therefore can't run on either team's current route to Claude. The developer should settle where the requests will be sent before writing the upload step. If the assistant must stay on Bedrock or Vertex AI, the design has to leave the Files API out.